Data storage outside the US is one of the organization restrictions in the Claude Tag API (beta, Claude Enterprise organizations only). An organization that stores its data outside the US receives `503` on every try of a request that adds repositories, plugins, credentials, or domain entries to a Bundle. Retrying therefore doesn't help. Requests that only remove are allowed.